**Tight confidence intervals prove my prompt comparison is solid, right? Each prompt variant synthesizes its corpus once, then I score that corpus many times.**

They prove less than you think. When you hill-climb a Claude-powered app (edit, re-run a fixed eval, repeat) and every rep, or repeated eval run, reads the same generated corpus, the reps and their confidence intervals capture only the noise of scoring one fixed build. The randomness of building the corpus is a separate noise term, and your setup draws just one sample of it per variant. No gate in the loop can see it, and it can be the larger of the two terms. Narrow intervals can therefore sit on top of a much noisier comparison.